**Big jobs in parallel, small jobs by hand**

A property-management app uses an agent to review leases. Some requests hold one lease and others hold three hundred, and the developer wants many agents working only on the large ones.

Claude Managed Agents (beta) handles the large case with dynamic workflows, where the agent writes a program that runs many agents in the background as a workflow run. They require the `multiagent_20261001` type, which Amazon Bedrock lacks. Since the agent chooses when to start a run, its system prompt should name both kinds of task. A contract reviewer uses this wording:

```text
You review contracts. When you're asked to review more than a few contracts, start a workflow run that reads them in parallel and combines the findings. Review one or two contracts yourself, without a run.
```

Replacing contracts with leases adapts it. The boundary matters for cost, because each agent in a run consumes tokens.